A proxy's byte counters, a load balancer's logs, and a cloud provider's quota and flow metrics are examples of the data that feeds a chart of inbound versus outbound traffic during an incident. The responder's own tools supply those queries. What `references/charts.md` in the claude-tag-oncall plugin for @Claude Tag contributes is the shape alone, which it calls the ingress/egress graph.